**Reading the smallest Claude program in Rust, one line at a time**

Two commands prepare a project for the Anthropic Rust SDK, a beta library for calling the Claude API:

```bash
cargo add anthropic
cargo add tokio --features macros,rt-multi-thread
```

The first pulls in the SDK itself. The second adds Tokio, the async runtime, because the library is async. With both in place, this program sends one message:

```rust
use anthropic::{
    Client,
    types::messages::{MessageCreateParams, MessageParam, Model},
};

#[tokio::main]
async fn main() -> anthropic::Result<()> {
    let client = Client::from_env()?;

    let params = MessageCreateParams::builder()
        .model(Model::ClaudeOpus5_6)
        .max_tokens(1024)
        .messages([MessageParam::user("Name three rivers in Europe.")])
        .build();
    let message = client.messages().create(params).await?;
    println!("{}", message.text());
    Ok(())
}
```

**The `use` block.** `Client` sits at the crate root. `MessageCreateParams`, `MessageParam` and `Model` come from `types::messages`.

**The entry point.** `#[tokio::main]` marks an `async fn main()`, and the return type `anthropic::Result<()>` lets `?` pass SDK errors upward.

**The builder.** `MessageCreateParams::builder()` offers one method for each request parameter, and `.build()` closes the chain. The model is the typed value `Model::ClaudeOpus5_6` rather than a string, in keeping with a library where every request and response has a type. Forgetting a required parameter stops the build, since such code doesn't compile.

**The call.** `client.messages().create(params).await?` sends the request and waits for the reply. Here `params` is handed over by value, which suits a program that asks once. Writing `create(&params)` is also accepted, and it leaves the parameters available for a later turn.

**The output.** `message.text()` returns the text of the reply, which the program prints.